Claude Pro, the paid chat plan for individuals, brings several benefits. It gives more usage per session than the Free plan does. Subscribers also get priority access to Claude during high-traffic periods. In addition, Pro includes early access to new features that help people get the most out of Claude.